**Q: We have no written tone rules for some channels. How many sample pieces does it take before Brand Voice stops rating the tone Low?**

Three. The Brand Voice plugin from Tribe AI, made for Claude Cowork, scores the Tone Matrix section of its generated brand guidelines context by context on the evidence available. Tone inferred from 3+ examples of content in that context is rated Medium. With just 1-2 examples, or when the tone is extrapolated from similar contexts, the rating is Low. Reaching High takes more than examples: explicit tone guidance has to exist for the context, and it has to match observed behavior.